**I thought token numbers only came from `usage`. Can I find out how much Claude has thought while it's still thinking?**

*A colleague says there's a way to get this in the stream, and I'm skeptical.*

Your colleague is right, though the feature is in beta. Send the `thinking-token-count-2026-05-13` beta header with your streaming Claude API request. The `thinking_delta` events then gain an `estimated_tokens` field, which approximates the reasoning tokens since the previous estimate. Summing those values tells you how much thinking has happened so far.

Two limits apply. The numbers are estimates, so `usage` remains the place to read billed tokens. Availability also depends on the model: Claude Opus 5.6 and Claude Sonnet 5.6 send estimates with any `display` value, and other models send them with any value except `"summarized"`.